Subtitles at a small film distributor are condensed by a Claude API tool. Its developer tends to run a batch of speed experiments, look over all the timings, and then decide what counts as good enough. The favourite setup somehow always qualifies.

A measured latency search, a staged comparison of many latency changes on an eval, fixes the order in which things are recorded. Before the first comparison, the plan and the five decision rules go into the report file: the wait and percentile, the quality bar, the cost limit per task, the test for a difference in seconds, and the tie-break. During the search, the results of each stage are written down before the results of the next stage are read. The purpose is that no rule gets chosen after its result has been seen. A rule changed later carries its reason beside it.